**After merging the logs of all threads in a Claude Managed Agents session, one delegated task appears under two event types. Is that a bug?**

It's expected. In this beta API, `agent.thread_message_sent` and `agent.thread_message_received` are named relative to the thread whose stream carries the event. "Sent" means this thread sent a message, and "received" means a message arrived on this thread from another one.

When the primary thread's agent hands a task to a subagent, the primary stream (the session-level stream) records `agent.thread_message_sent`, with `to_session_thread_id`, `to_agent_name` and `content`. The child's own stream records that same delegation as `agent.thread_message_received`. Keep track of which stream each log line came from, since the event type alone doesn't tell you whether the primary agent or a subagent was speaking.